**`continue: false` on `TaskCreated`**

`continue: false` has no effect when a Claude Code `TaskCreated` hook returns it. `TaskCreated` is the event that runs while the `TaskCreate` tool is creating a task. Claude Code disregards the value for this event, and Claude carries on with its work. What the hook can do is block the task itself, using exit code 2 or the JSON `{"decision": "block", "reason": "..."}`.